Converting a website into markdown that is clean and LLM-ready, or into structured data, is the job a Claude Code user can hand to a plugin from the Claude plugin marketplace. That plugin brings scraping, crawling and web search into Claude Code itself, and its listing claims the conversion works on any website. Its name is Firecrawl.